"One feature at a time" is a rule in the example CLAUDE.md of Anthropic's repository anthropics/cwc-long-running-agents, a set of conventions for a long-running Claude Code agent. It tells Claude to work on exactly one item per session from `PROGRESS.md`, the handoff note kept between sessions. That item has to be finished, with tests passing and a screenshot verified, before another is started. If the user gives Claude a new task mid-session, Claude adds it to `PROGRESS.md` and finishes the current item first.